**Q: Does Anthropic expect agentic coding to stay a developer thing in 2026, or spread further?**

It expects agentic coding to spread. In Trend 7 of its 2026 Agentic Coding Trends Report, titled "Non-technical use cases expand across organizations," Anthropic anticipates steady growth in agentic coding used by functional and business-process teams. It says this will be one of the most significant trends in 2026. In Anthropic's forecast, these teams use agentic coding for two purposes: creating their own solutions to problems they experience, and improving the processes they use every day.